**Is an unmarked write a sign of invalidation?**

Not necessarily. Picture a research assistant on the Claude API whose only `cache_control` breakpoint is on its system prompt, yet whose responses show additional 5-minute cache writes on turns that searched the web. Nothing in the prefix has broken, and there is no invalidator to chase. When caching is already in use on a request, the API automatically writes a 5-minute entry following the tool results. The cause is the server tool, and web search is one example of the tools that behave this way.